Q: We've run IT for years with scripts and checklists for joiners and leavers. How does Serval approach access grants and the employee lifecycle, and can we trace what it did?

A: Serval's listing on Claude Marketplace says it automates access and the employee lifecycle by running just-in-time access, onboarding, and offboarding through workflows it calls "deterministic, auditable." Auditable speaks to your question about tracing, since the workflows are meant to be open to later inspection. In Serval, workflows are code-based: admins describe what they need in plain language, Catalyst (Serval's AI agent powered by Claude) drafts the workflow, and admins review and publish it. These claims about the workflows are Serval's own description of its product.